**Automatic tier advancement in the Claude API**

Automatic tier advancement moves an organization from one Claude API usage tier to the next on the basis of usage thresholds. A usage tier is the level that defines the organization's spend limits and rate limits. The automatic process has a ceiling: it operates only up to Tier 4. An organization can check which tier it has reached in the Claude Console.